Amazon Bedrock offers Claude API version `2026-10-21` for Claude 4.7 and later models only. Calls on Bedrock to a model numbered 4.6 or lower stay on the API version they use today. With an SDK, that means remaining on the currently installed SDK version. Where the code sets the API version itself, it keeps sending the same version as now. Those calls can move to `2026-10-21` once they have first been switched to a Claude 4.7 or later model.